**We're about to rotate our Inference hooks signing secret for the first time. Can I just swap the value on my server at the same moment and delete the old one?**

Keep the old one a little longer. For Inference hooks in a Claude Enterprise organization, rotation is an immediate cutover, but requests signed with the previous secret may keep arriving for about a minute, along with any that were already in flight. A server that knows only the new secret would reject those late arrivals.

During the switchover, have your AI security server accept a signature from either secret. Given your own Python function `verify(secret, headers, body)` that returns True for a valid signature:

```python
valid = verify(new_secret, headers, body) or verify(old_secret, headers, body)
```